One lookup, four platforms

A consultancy's lead developer, Ingrid, serves clients who reach Claude in different ways. She is writing one helper that fetches a skill by ID and wants to know what varies between clients and what stays fixed.

The beta Get Skill endpoint, `GET /v1/skills/{skill_id}`, has example requests for four platforms:

- The Claude API uses `api.anthropic.com` with an API key as bearer token.
- Claude Platform on AWS uses `aws-external-anthropic.$AWS_REGION.api.aws` with SigV4 signing.
- Google Cloud (Anthropic managed) uses `claude.googleapis.com` with a gcloud access token.
- Microsoft Foundry uses `$ANTHROPIC_FOUNDRY_RESOURCE.services.ai.azure.com` with an `api-key` header.

Every one of the four URLs ends in `/v1/skills/$SKILL_ID`, and all four examples send the same version header:

```
anthropic-version: 2026-10-21
```

Ingrid can share those two parts and configure the host, path prefix and authentication per platform.